Five steps carry a request for generative art through to a working piece. Claude first works out what aesthetic the user is seeking, then writes 4-6 paragraphs describing a computational approach, a text called an algorithmic philosophy. After that it builds the algorithm in code, decides which parameters should be tunable, and adds sliders or inputs that match them. This path from request to philosophy to implementation is the creative process defined by Anthropic's algorithmic-art skill in the anthropics/skills GitHub repository.